**Q: Once I have a citation object from a Claude API response, how do I tell which document it came from and what passage was used?**

Three fields give you the basics. `document_title` names the cited document, `cited_text` holds the passage taken from it, and `type` identifies the citation format. When the source is a plain text document, `type` is `char_location`. In Python you read them as attributes of each item in a text block's `citations` list:

```python
citation_dict = {
    "type": citation.type,
    "cited_text": citation.cited_text,
    "document_title": citation.document_title,
}
```

In the Claude Cookbook's pet store support example, one citation had the type `char_location`, the title "Order Tracking Information", and a sentence about tracking emails as its cited text.